An agent in Claude Managed Agents (beta) is a reusable, versioned configuration that defines a persona and a set of capabilities. Five things are bundled inside it: the model, the system prompt, the tools, the MCP servers that provide standardized third-party capabilities, and the skills that supply domain-specific context. Together these settings shape how Claude behaves during a session.